`IZoomVideoSDKUser` represents a participant in the Zoom Video SDK for Windows. An application gets one from `session->getMyself()` or from callbacks. `getUserID()` returns the unique user ID and `getUserName()` the display name. `isHost()` and `isManager()` report the participant's role. `getVideoStatus()` returns a `ZoomVideoSDKVideoStatus` holding the video on/off state, and `getAudioStatus()` returns a `ZoomVideoSDKAudioStatus` holding the audio mute state. The Zoom plugin's Windows API reference documents these methods.

```cpp
IZoomVideoSDKUser* me = session->getMyself();
const zchar_t* name = me->getUserName();
bool host = me->isHost();
ZoomVideoSDKAudioStatus audio = me->getAudioStatus();
```